**Q: Claude Sonnet 5.6, numeric answer only. Instruction before or after the question?**

Before, and in the user message. If a question asks Claude Sonnet 5.6 to reply with nothing but a number, the model might miscalculate unless your instruction comes ahead of the question. On the Claude API, that ordering can look like this:

```json
{
  "role": "user",
  "content": [
    { "type": "text", "text": "Answer with only a number." },
    { "type": "text", "text": "What is 17 times 24?" }
  ]
}
```

The first text block holds the instruction and the second holds the question. This advice concerns Claude Sonnet 5.6 and questions that request only a number.